On his first day as a sales rep, Tomás is told to use the company's brand plugin to draft outreach. He asks a colleague what he can type to start it and where those entries are defined.

The colleague points him to the `commands/` directory of Brand Voice, Tribe AI's plugin for Claude Cowork. Commands are the explicit entry points a user invokes, and the directory holds three files, each defining one slash command:

```
commands/
├── discover-brand.md        # /brand-voice:discover-brand
├── enforce-voice.md         # /brand-voice:enforce-voice
└── generate-guidelines.md   # /brand-voice:generate-guidelines
```

The first searches connected knowledge bases for brand materials, the third produces guidelines, and the second writes content against those guidelines. For his outreach, Tomás uses the second:

```
/brand-voice:enforce-voice Draft a cold email to a VP of Sales at a mid-market SaaS company
```